**What a class name reveals about its package in the Claude API Java SDK**

Many class names in the Claude API Java SDK hint at the endpoint they serve. `client.messages()` works with types from `com.anthropic.models.messages`, and `client.beta().messages()` works with types from `com.anthropic.models.beta.messages`. A leading `Beta` usually points to the second package.

The response types show the pattern clearly. A non-beta call deals in `Message` and `StopReason`, while the beta endpoint has its own counterparts, `BetaMessage` and `BetaStopReason`. Tool classes follow suit: names matching `Tool*`, such as `ToolBash20250124` and `ToolTextEditor20250728`, are non-beta and share a package with `ToolUseBlockParam` and `ToolResultBlockParam`, whereas `BetaTool*` classes belong to the beta endpoint. Three more prefixed names land in `com.anthropic.models.beta.messages`: `BetaContextManagementConfig` for context editing, and the two MCP classes, `BetaMcpToolset` and `BetaRequestMcpServerUrlDefinition`.

Two names do not fit the shortcut.

The first is `MessageCreateParams`, the request type. It carries no prefix in either package, so the same simple name refers to two different classes. Only the client path settles the choice:

```java
// in a class that calls client.messages()
import com.anthropic.models.messages.MessageCreateParams;
```

```java
// in a class that calls client.beta().messages()
import com.anthropic.models.beta.messages.MessageCreateParams;
```

The second is `AnthropicBeta`, which holds the beta-flag constants. The word appears in its name, yet the class is not stored with the beta request and response types. It sits one level higher, in `com.anthropic.models.beta`, so its import has no `.messages` segment:

```java
import com.anthropic.models.beta.AnthropicBeta;
```